**When `rate_limits` appears in the Claude Code status line JSON**

`rate_limits` is an optional object in the JSON that Claude Code pipes to a status line script, and it reports how much of a usage or spend limit has been consumed. It is included only for claude.ai Pro, Max and Ultra subscribers, or for a user behind a Claude apps gateway that sets a spend limit for them. Meeting one of those conditions isn't enough on its own: the object shows up only after the session's first API response.